A whiteboard at a coworking space operator shows a proposed redesign of its Claude support chatbot, with several new layers between the member and the answer. The chatbot started with desk bookings and now covers meeting room credits, mail handling and guest access. Its prompt has barely changed since launch.

Application architecture can evolve as a chatbot becomes more complex, but less exhaustive options deserve consideration before any layer is added. One is to make sure the current prompts are delivering all they can, by optimizing them through prompt engineering. Anthropic's prompt engineering guides cover how to write the most effective prompts.

For this team, that means reworking the launch-day prompt for the newer topics first. Another light option is adding tools to the prompt. A heavier change, such as a separate intent classifier, needs an additional call to Claude and can increase latency.